**Is MTTR the number the breakdown-diagnosis skill in Claude for Manufacturing is meant to be judged on?**

Yes. The breakdown-diagnosis skill names mean time to repair (MTTR) as its metric. That choice matches the problem the skill describes for itself: it says that "the largest component of MTTR is usually not the repair, it is working out what is wrong." The skill addresses that diagnostic portion by assembling evidence the technician has no time to gather and ranking likely causes, each with its supporting evidence and the cheapest test that would tell the candidates apart.